A wedding florist needs to register as a vendor with a new venue, update listings on her own shop site and pull last month's orders from a wholesaler account that requires her sign-in. She knows exactly which sites are involved and wants the clicking taken off her hands.

All three are jobs for Claude in Chrome, the browser extension available to paid plan users on Chrome. It is ideal for taking action on specific websites: filling forms, clicking buttons, navigating interfaces and making changes to live pages. It also suits targeted tasks or information gathering behind a login or using her permissions, which covers the wholesaler orders.

If the monthly order pull becomes routine, that fits too. Claude in Chrome executes well-defined workflows through skills or shortcuts, which are saved workflows that she creates to repeat a proven process.